A developer who knows containers well is puzzled: a sandbox's audit log should be in a log directory, but the directory is empty. He wants to see what state the container was in and what a correct outcome would look like.

The openshell-policy project in anthropics/claude-quickstarts described this in its test of OCSF JSON export (structured audit events) on NVIDIA OpenShell 0.1.2 with the docker driver. The supervisor container ran as `65534:65534` with a read-only root filesystem, and its `/var/log` was empty and root-owned. The project expected one of two results. One was the JSONL file that OpenShell's docs describe, `/var/log/openshell-ocsf.YYYY-MM-DD.log` inside the sandbox, placed on a writable path. The other was a startup error saying export is unavailable. It got neither: no file appeared and no error was logged.